The shared company profile of Anthropic's claude-for-legal plugins, `company-profile.md`, holds nine kinds of information, according to the law-student `cold-start-interview` skill: practice setting, company name, industry, what-you-sell, size, jurisdictions, regulators, risk appetite and escalation names. These are not to be re-asked once the profile exists. Plugin-specific questions, such as playbook positions, review framework, house style and supervision model, stay with each plugin.